**I build location features for a living and a colleague mentioned the TomTom Maps MCP Server. My impression is that it's only a geocoder. Is that right?**

No, its scope is wider than geocoding. According to its listing in the Claude marketplace, the TomTom Maps MCP Server "simplifies geospatial development by providing seamless access to TomTom's location services." The services that the listing names include search, routing, traffic and dynamic map rendering, and it adds that native modules come bundled with the server. Geocoding is part of the offering, through tomtom-geocode and tomtom-reverse-geocode, but those are two of the 15 tools that the TomTom Maps plugin lists.